Pasting file contents into every prompt has become tedious for the developer of a community-radio playlist manager. She would rather let Claude Fable 5.1 ask for a file when it needs one.

A custom tool on the Claude API does this. It is an entry in `tools` with three fields: `name`, `description` and `input_schema`, which describes the arguments. A file reader in Python looks like this:

```python
tools = [
    {
        "name": "read_file",
        "description": "Read a UTF-8 text file from the working directory.",
        "input_schema": {
            "type": "object",
            "properties": {"path": {"type": "string"}},
            "required": ["path"],
        },
    }
]
```

The schema declares an object with one required string, `path`. She passes `tools=tools` with `model="claude-fable-5-1"`. The model's request comes back as a `tool_use` block, her code reads `path` from `block.input`, and it replies with a `tool_result` block holding the file's text.